**How Web Search Changes Claude's Answers**

On March 20, 2025, Anthropic announced that its AI model Claude could search the internet. The stated aim was responses that are more up to date and more relevant. At launch the feature worked in conversations with Claude 3.7 Sonnet, and Anthropic's description of it rested on three ideas: recency, citation and conversational delivery.

*Recency.* According to Anthropic, web search gives Claude access to the latest events and information. The company tied the benefit to a particular kind of work, saying that search boosts Claude's accuracy "on tasks that benefit from the most recent data." Anthropic also described the feature as expanding Claude's knowledge base with real-time insights, so that answers rest on more current information.

*Citation.* A citation here is a direct reference to a source that a response drew on. Anthropic said that when Claude incorporates information from the web into a response, it provides direct citations. Their purpose is to let the reader easily fact-check the sources.

*Conversational delivery.* The user does not have to find search results personally. In Anthropic's account, Claude processes the relevant sources and delivers them in a conversational format.

Citation and delivery work as a pair. Claude takes on the job of locating and processing material from the web, and the direct citations give the user a way to go back to that material and check it.